**We run three agents whose `context_token_threshold` values are 30,000, 50,000 and 120,000. What do those numbers become once `compaction_control` is gone in `anthropic` Python SDK 1.x?**

Each threshold carries over as the `value` of the `input_tokens` trigger in a `compact_20260112` edit, which configures server-side compaction (beta `compact-2026-01-12`). The Claude API sets a minimum of 50,000 for that value. Your 50,000 and 120,000 thresholds transfer unchanged, and the 30,000 one must be raised to 50,000.

```python
# 0.x
runner = client.beta.messages.tool_runner(..., compaction_control={"enabled": True, "context_token_threshold": 30_000})

# 1.x
runner = client.beta.messages.tool_runner(
    ...,
    betas=["compact-2026-01-12"],
    context_management={"edits": [{"type": "compact_20260112", "trigger": {"type": "input_tokens", "value": 50_000}}]},
)
```

Mention the raised value in your upgrade notes, since that agent no longer uses its old threshold.